Expecting pages of how-to text, a developer on a catering-quote app asked the Claude API which document abilities exist. What came back for each was brief, and she suspects a truncated response.

The response is complete. Listing Agent Skills with the Skills API returns each Skill's metadata, which means its name and description. Her call, in the Python SDK with `client` already created, was:

```python
skills = client.skills.list(source="anthropic")
```

This lists the Anthropic-managed Skills: `pptx`, `xlsx`, `docx` and `pdf`.

The metadata has a specific role. Claude loads it at startup to determine which Skills are available, without loading their full instructions yet. A name and description are enough for that stage. For her quote app, the list tells her which Skills exist, for example `docx` for creating and editing a Word quote or `pdf` for generating a PDF one.